**`request_uri` and the approval redirect**

`request_uri` is the value that `auth.claude.com` returns from a pushed authorization request in Linked billing, a beta feature of Claude Platform OAuth. Redirect the browser to `https://auth.claude.com/oauth/authorize` with `client_id` and `request_uri` as query parameters. A `request_uri` works once and expires after 10 minutes, so send a new pushed authorization request for each click. In this Python code, `response` is that request's HTTP response and `CLIENT_ID` is your app's client ID.

```python
from urllib.parse import urlencode

query = {"client_id": CLIENT_ID, "request_uri": response.json()["request_uri"]}
approval_url = f"https://auth.claude.com/oauth/authorize?{urlencode(query)}"
```